An onboarding product highlights buttons on customer websites and stores each position as a fraction of the screen's width and height. Its developer already shrinks screenshots to the size Claude processes, yet asking for values between 0 and 1000 gives poor results.

The recommended approach on the Claude API is to request absolute pixel coordinates explicitly, with a prompt such as: "Return the click point for the Submit button as `[x, y]` in pixel coordinates." Because the screenshot was resized before upload, the answer applies directly to the file that was sent. Fractions, known as normalized coordinates, are then computed in her own code. The divisor is the size of the sent image. The original screenshot's size is wrong, and so is the padded size that Claude produces by rounding up to multiples of 28.

```python
# x, y: the point Claude returned
rel_x, rel_y = x / sent_width, y / sent_height
```